**When switching off Chat or file analysis changes nothing (Claude for Government)**

An administrator may turn off Chat or Advanced file analysis and see no change for some members. Starting November 10, 2026, that is the expected result for anyone who runs Claude Desktop 4.29.0 or later and whose Claude for Government settings include Cowork (longer tasks that Claude carries out on its own). Such members receive the **Standard** home, where Chat and Cowork are combined. The `desktopHome` value in a device management profile is not the way to pick a different home; the **Config** page is.